**Where identity and groups are handled after leaving Claude Enterprise**

An organization that wants to add users and groups, connect SSO and SCIM, and apply permission policies group by group for Claude Desktop on a third-party provider (3P) does that in the web-based Enterprise Admin Console. The other two ways to manage settings, an MDM profile and a bootstrap server, work differently: admins control access with those tools plus the identity tools of their cloud provider. Whichever route is chosen, the migration hands four responsibilities to the organization's admins: monitoring, cost controls, device configuration, and the cloud account itself.